**After an `invalid_tag_value` error I corrected the value, and now the same project tags call fails with `tag_key_archived`. Is my new value also bad?**

The second error isn't about the value. Both codes are `400` errors from the Claude Admin API for project tags (beta, header `ce-project-tags-2026-10-09`), but they point at different halves of a tag, which pairs a tag key with a value.

`invalid_tag_value` means that a value breaks one of the rules for tag values, and the fix is to send a value that follows those rules. `tag_key_archived` means that the tag key itself is archived, so rewriting the value doesn't address it. You can read either code from `error.details.error_code`. Neither error names the tag at fault when the request holds several.